A game studio's IT developer logs every decision that the studio's prompt scanner makes. When someone reviews a blocked Claude request later, he matches it to his logs by guessing from timestamps.

Inference hooks for Claude Enterprise organizations offer a direct link. The scanner is an AI security server, and the verdict it returns to Anthropic can include `reference_id`, the server's own identifier for that evaluation:

```json
{
  "action": "deny",
  "deny_reason": "This request is blocked by studio policy.",
  "reference_id": "scan_01HXPT4R9V"
}
```

Anthropic records the value on the denial's `inference_hooks_request_denied` compliance activity, so he can look up the same ID in his logs. The end user never sees it. It is a string or null of at most 50 characters drawn from `[A-Za-z0-9._:/-]`. It should stay opaque, holding no request content and no personal data.